A newly appointed chief operating officer at a regional furniture chain has been asked by her board to present a plan for adopting AI. She wants an organized method that was worked out with companies in her own industry, because a loose list of ideas will not persuade the directors.

Anthropic's The Enterprise AI Transformation Guide for Retail addresses this need. It is written for retail leaders and presents a structured approach to AI adoption. Anthropic says it developed the approach working alongside retail leaders like Shopify, L'Oréal, and Lotte Homeshopping, so she can tell her board where the method comes from. The guide is published among the resources on claude.com and is listed as a 34-minute read. Its approach runs from laying a foundation, to launching strategic pilots, to scaling what works.